Long, neatly bulleted answers keep earning top marks in tests of a Claude-powered home-brewing coach, even when a shorter reply gave better advice. The developer had a second language model score each answer against written criteria and was about to freeze those criteria for all future runs.

That scorer is an LLM grader, also called a model judge, and the criteria are its rubric. In an eval of a Claude app, such graders are convenient and usually reasonable. They have two known weaknesses: they can be gamed, and they can fixate on surface features of an output.

The safeguard is human review before the rubric is locked in. Show graded examples, each output with its grade, to the person who relies on the eval, and confirm that the grades measure the right thing. For the brewing coach, that review exposes the formatting bias while the rubric can still change.